**What baseline did Anthropic use when it paired Claude Sonnet 5 with an Opus advisor on coding tasks? Was it run alongside the pairings?**

The baseline is 77.4%, the score of Claude Sonnet 5 working alone at its default effort over two runs, and those runs came ten days after the pairings. In the pairings, Claude Sonnet 5 was the executor, the model doing the task, and Claude Opus 5 was the advisor it could consult. All of this ran on Anthropic's subset of the SWE-bench Pro coding benchmark through the same test setup.

The default-effort pairing ran twice, on August 7 and August 8, 2026, the second being an exact replication of the first. The low-effort pairing ran once, on August 8, 2026. Both pairings are compared with that same default-effort 77.4%.